Infusing AI into everything it does for customers, business partners, and employees is a goal Rakuten pursues across the whole company. According to Anthropic's July 20, 2026 article "Working at the frontier: How Rakuten builds agents overnight with Claude Fable 5," Rakuten is remaking itself around AI in this way and calls the effort "AI-nization."